Moving tool-handling code from the beta path to the non-beta path of the Claude API Java SDK changes how a tool call's input becomes a typed object. On `BetaToolUseBlock`, the call is `.input(MyInput.class)`. Neither `ToolUseBlock` nor `ServerToolUseBlock` provides `.input()`, so the non-beta code converts the value from `._input()`. `MyInput` stands for your own class and works there as a record or with `@JsonProperty` on its fields, and `Map.class` is the alternative target.

```java
// beta: BetaToolUseBlock
.input(MyInput.class)

// non-beta: ToolUseBlock, ServerToolUseBlock
._input().convert(MyInput.class)
```